A library cataloguing agent written in C# estimates how much its history shrank by comparing string lengths before and after each call to Claude. The figure is in characters, and it is only a guess.

When context editing (a beta Claude API feature set through the request's `ContextManagement` property) is in use, the response reports the number in tokens. In the Anthropic C# SDK, `resp.ContextManagement.AppliedEdits` lists the edits that were applied, and each entry has `ClearedInputTokens`. This metadata is not one of the content blocks. It sits on its own `BetaMessage.ContextManagement` field, which is nullable, so the code guards it before reading:

```csharp
BetaMessage resp = await client.Beta.Messages.Create(betaParams);

if (resp.ContextManagement is { } ctx)
{
    foreach (var edit in ctx.AppliedEdits)
        Console.WriteLine($"cleared {edit.ClearedInputTokens} tokens");
}
```

The pattern `is { } ctx` enters the block only when the field has a value.